# Briefing: Flow and User Experience in Interactive Claude Code Commands

**Subject.** The command-development skill in Anthropic's plugin-dev plugin (repository anthropics/claude-plugins-official) gives guidance on sequencing questions in a slash command that collects input through the AskUserQuestion tool, which shows the user labeled options.

**Flow guidance.** Questions should come in a logical order, and later questions should use earlier answers. A command should ask only what it needs, put related questions together, and indicate where in the flow the user currently is.

**User-experience guidance.** The skill asks authors to tell the user what to expect, explain the purpose of the questions, and suggest recommended options as defaults. The user should be able to cancel or restart, and the command should summarize its actions for confirmation before executing them.

**An example of ordering.** The skill shows the multi-agent-swarm plugin's launch command as a real-world case. Its interactive mode begins only if the user supplied no task list file. The setup questions then arrive in a set sequence: how many agents to launch, how to define tasks, and how the agents should coordinate. The first answer is reused later, since it sets how many times the Guided task-creation loop repeats.

**How that command ends.** Once every agent's task details are collected, the command gives Claude five closing steps:

```markdown
1. Ask for project name
2. Generate task list in proper format
3. Save to `.daisy/swarm/tasks.md`
4. Show user the file path
5. Proceed with launch using generated task list
```

The user therefore sees where the file was saved before the swarm launches from it.